**Voice mode in the Claude apps**

Voice mode is the feature of the Claude apps that turns a chat into a complete spoken conversation. A person says a prompt aloud and listens to Claude's reply, with no need to type or read. That makes it a good fit for moments when the hands are occupied and the mind is free. Typical uses include a briefing on the day ahead while getting ready, exploring a new topic during a commute, a workout or chores, thinking out loud to develop an idea, and rehearsing for an interview or an important conversation.

Every plan includes voice mode: Free, Pro, Max, Ultra, Team and Enterprise. It runs on Claude Mobile (iOS and Android), Claude Desktop and the web, although it is built to work best from a phone. Talking with Claude from an Apple Watch is possible too. Voice conversations count toward the regular usage limits of the person's subscription plan.

The default way of talking is called hands-free mode. Claude listens continuously and answers once the speaker finishes a thought. It is designed to handle natural pauses without cutting anyone off, so people can speak at their own pace. Hands-free mode performs best in quiet surroundings. When Claude does interrupt, the speaker only has to start talking again, and Claude stops and listens.

Voice and text share one conversation, and the earlier context carries over whenever the person moves from one to the other. Someone who began by typing can continue hands-free, and someone who is speaking can return to the keyboard to enter something exact, such as a URL or a piece of code.